For a video-game studio's bug-reproduction helper, QA testers paste log after log into a single conversation until it becomes unwieldy. The helper calls Claude Opus 4.6 through Amazon Bedrock (bedrock-runtime), and its developer wonders whether an upgrade is required before old logs can be summarized automatically.

No upgrade is needed. Threshold compaction, which summarizes older context when input tokens reach a set trigger, is in beta on Amazon Bedrock (bedrock-runtime), through the Messages API only. It covers Claude Opus 5.6, 5.5, 5, 4.8, 4.7 and 4.6; Claude Sonnet 5.6, 5.5, 5 and 4.6; Claude Fable 5.2, 5.1 and 5; Claude Mythos 5.2 and 5.1; and Claude Haiku 5.5. Claude Mythos 5 and Claude Mythos Preview are not on that list.

The developer adds a `compact_20260112` edit to `context_management.edits` and sends the `compact-2026-01-12` beta header.